**The scaling formula in `to_display`**

`to_display` is a helper you write for a beta computer toolset driver in Anthropic's Python SDK. It maps a point from Claude's computer use tool, given in screenshot pixels, onto the real display. Multiply x by the display width and floor-divide by the screenshot width; treat y the same with heights. Going back to screenshot pixels inverts the ratio. The TypeScript version uses `Math.floor` in place of `//`. This excerpt shows only the arithmetic, without the bounds check.

```python
SCREENSHOT_SIZE = (1280, 720)
DISPLAY_SIZE = (2560, 1440)

def to_display(coordinate: list[int]) -> tuple[int, int]:
    x, y = coordinate
    width, height = SCREENSHOT_SIZE
    return x * DISPLAY_SIZE[0] // width, y * DISPLAY_SIZE[1] // height

to_display([640, 360])  # (1280, 720)
```